The `_wo_version` suffix marks the companion argument that every write-only argument has in the Anthropic Terraform provider (beta). A write-only argument is one whose value Terraform sends to the API without storing it in state or plans. For `token_wo`, the companion is `token_wo_version`. Changing the companion causes the new value to be sent to the API, which is the step to take after rotating a secret, for example.